**Q: New to Managed Agents on Bedrock. If I pass only my agent's ID when I create a session, which version of the agent do I get? Can I choose an older one?**

The ID alone gives you the latest version, pinned for that session. On the Create Session endpoint of Claude Managed Agents on Amazon Bedrock (`POST /anthropic/v1/sessions`, beta API), the `agent` parameter takes three forms:

- An agent ID string, which pins the latest version for the session.
- An agent object with both `id` and `version`, which uses that specific version.
- An object with `type: "agent_with_overrides"`, which refers to an agent and replaces some of its configuration for this session.

To run an older version, send the second form with its version number. The string form looks like this:

```json
{"agent": "<agent ID>", "environment_id": "<sandbox ARN>"}
```